A tabletop-style storytelling app on Claude Fable 5.2 hosts campaigns that last for weeks. To keep them manageable, the developer's code deletes old messages and pastes in its own recap. Requests now fail with a 400 error that says `The block is bound to a different conversation`.

The error comes from the prefix check, which tests whether anything before a thinking block has changed since the model produced it. The check covers `system`, `tools` and every earlier message, so it requires an append-only history. Removing or rewriting earlier messages breaks that.

Compaction on demand fits this need. It is a beta feature, enabled with the `compact-2026-09-04` beta header, that lets the developer choose when older turns are replaced with a summary, for example at the end of a chapter. It helps keep the history append-only, as do mid-conversation tool changes when the toolset has to change.